**Q: I'm new to this. My agent only runs a handful of turns. Will context editing or compaction lower my Claude API bill?**

Probably not at that size. Context editing (clearing old tool uses or prior thinking) and compaction are most effective in conversations that outgrow the context window. The Claude Cookbook's cost-optimization guide (August 9, 2026) tried both beta features on a Sonnet claims agent whose longest task was six turns of small JSON results. Neither the tool-clearing trigger nor the compaction trigger was reached, and six turns carried too little prior thinking for thinking clearing to matter. Both configurations cost about $0.050 per task, the same as the agent without them.